**The JSON Schema already spells out my tool's fields. What would sample inputs teach Claude on top of that?**

Entries in `input_examples`, an optional field on a Claude API tool definition, are concrete patterns of well-formed calls, and they signal three things: when to include optional parameters, what formats to use, and how to structure complex inputs.

Take a `get_weather` tool with a required `location` and an optional `unit`:

```python
"input_examples": [
    {"location": "Tokyo, Japan", "unit": "celsius"},
    {"location": "New York, NY"},
]
```

The first entry shows a format for `location` and a call that includes `unit`. The second shows a call without it. For a tool with nested objects, an example would also show how the nesting is laid out. Each entry has to be valid against the tool's `input_schema`.